**What a vector database does during a RAG search**

A vector database stores embeddings, the numerical vectors that capture the meaning of text. During a RAG (retrieval-augmented generation) search, it receives the embedding vector of the user's question and finds the stored vectors closest to it in the high-dimensional embedding space. The Claude Academy course "Claude with Google Cloud's Vertex AI" illustrates this with a query vector of "0.1, 0.89", for which the database returns the closest stored vector, "0.295, 0.955".